**Q: What setup does Anthropic's legal team use to give Claude context for privacy impact assessments?**

Two pieces work together. MCP servers connect Claude to a Google Drive folder of prior privacy impact assessments (PIAs), which gives Claude access to earlier work. A Skill is paired with that connection, and it captures the company's format along with the issues to look for in each new assessment. Anthropic's guide "How Anthropic's Legal team uses Claude" gives the background: writing PIAs from scratch was tedious, even when assessments followed similar patterns.